A learning designer opens the main instruction file of a lesson-leveling tool and cannot find the actual teaching rules or page templates. She wants to know where they are kept and whether they always get used.

In the `k12-lesson-differentiation` skill from anthropics/k12-teacher-skills, they live in per-subject reference files. Step 0 requires Claude to detect the subject from the lesson or the request and read the matching file:

- math: `references/math.md`
- ELA: `references/ela.md`
- science: `references/science.md`
- social studies: `references/social_studies.md`

Loading the matching file is mandatory because it carries the pedagogy for Steps 1 and 3. That includes identifying the lesson to adapt, curriculum detection, the eight differentiation rules R1–R8, the document content templates and the differentiation.json mapping. The paths are relative to the folder holding the skill's SKILL.md, and Claude is told to use absolute paths.